A communications director asks in-house counsel whether she can build a public statement on the account of a lawsuit that was drafted the day it arrived. The `matter.md` template written by the `/matter-intake` skill, in the litigation-legal plugin from anthropics/claude-for-legal, carries a warning for this moment.

The Initial theory paragraph, which covers our story, their story, the pivot fact and the initial posture, is followed by this tag:

```
[SME VERIFY — theory at intake is a working hypothesis; confirm with outside counsel before any filing or material communication that assumes this framing]
```

The reason is in the tag: the theory at intake is only a working hypothesis. If her statement is a material communication that assumes that framing, counsel confirms the theory with outside counsel first. A filing needs the same confirmation.